**Giving a TypeScript MCP client its name, version and options**

Identity and configuration are passed as two separate objects when a TypeScript program creates a Model Context Protocol (MCP) client with SDK 2.0.0 or higher. The name and version go first. Options such as `versionNegotiation` go second, outside the identity object. Both are arguments to the `Client` constructor from `@modelcontextprotocol/client`:

```typescript
import { Client } from "@modelcontextprotocol/client";

const mcp = new Client(
  { name: "mcp-client-typescript", version: "1.0.0" },
  { versionNegotiation: { mode: "auto" } },
);
```